**Q: The branch I release my plugin from has a slash in its name. Can I just paste the GitHub folder link when submitting to Anthropic's directory?**

Don't paste a folder link for that branch. Normally, pasting a link to a folder on a branch into **Repository** lets the developer portal at claude.ai/directory/manage fill in the path and branch, but branch names containing a slash are the exception. You have two ways to enter them on the **Source** step. Type the branch name in the **Branch or tag** field, or put it in **Repository** using this form:

```
owner/repo@branch
```

Either way, that branch becomes the tracked branch the directory follows for new versions of the plugin.